One unreadable transcript page should not halt a whole Claude Compliance API export or cause collected data to be thrown away. When a local session (run on a user's machine) fails even when read oldest first, the exporter holds on to the pages it fetched, flags that session as incomplete and moves to the remaining work without resending the failed request. It then reports the failure to its Anthropic representative, quoting the response's `request-id` header. The error that triggers this handling is the 400 with error code `transcript_page_read_limit_exceeded`.